A person who wants Claude to draw on specialized knowledge or follow a particular workflow is looking for the feature called skills. No paid subscription is needed, because Free accounts have skills alongside Pro, Max, Ultra, Team, and Enterprise accounts. The requirement to check is code execution, which has to be turned on. Developers can reach the same feature in two other places: in Claude Code, and through the API, where skills are in beta for all users of the code execution tool.